**Variables that raise Claude Code's background time limits**

Three environment variables, in milliseconds, raise the limits on background Bash and PowerShell commands in unattended Claude Code sessions:

- `BASH_DEFAULT_BACKGROUND_TIMEOUT_MS` above `1800000` raises the 30-minute default and leaves foreground timeouts alone. It requires v2.1.336 or later, and exceeding 2 hours also requires raising the maximum.
- `BASH_DEFAULT_TIMEOUT_MS` above `600000` raises the 10-minute default of a `-p` run with a text prompt.
- `BASH_MAX_TIMEOUT_MS` above `7200000` raises the 2-hour maximum.

Raising either of the last two changes foreground timeouts as well.

```bash
export BASH_DEFAULT_BACKGROUND_TIMEOUT_MS=3600000
```